**`messages.create` as a code reviewer**

`messages.create` in the Anthropic TypeScript SDK can run a code review through the Claude API in about 20 lines. The code goes in a string, the string is embedded in a user message, and the `system` parameter sets a reviewer persona.

```typescript
import Anthropic from "@anthropic-ai/sdk";

const client = new Anthropic();

const buggyCode = `
function add(a, b) {
  return a - b;
}
`;

const response = await client.messages.create({
  model: "claude-sonnet-5",
  max_tokens: 2048,
  system: "You are a terse senior code reviewer. Give feedback in one paragraph.",
  messages: [
    { role: "user", content: `Review this code:\n${buggyCode}` },
  ],
});

for (const block of response.content) {
  if (block.type === "text") {
    console.log(block.text);
  }
}
```

When the script runs, `claude-sonnet-5` spots that `add` subtracts and reports it in one paragraph.